**`content_hash` in desktop extension attestations**

`content_hash` is a string inside each entry of the `attestations` array on a `desktop_extension_allowlisted` activity, the Claude Compliance API record of a desktop extension being added to an organization's allowlist. It is a digest of the legal text that was accepted and serves to identify the version of that text. The value is stored as the actor's client reported it. It has not been verified against a known document.